If a backfill job under one linked organization sends 450 requests in a minute, only 150 remain that minute for every other key, linked organization and compliance endpoint belonging to the same parent. The reason is that Claude Platform's Compliance API applies a single rate limit of 600 requests per minute to each parent organization. Calls to remote session endpoints must also fit within a second request budget layered on top, which local session endpoints do not carry.